A school librarian, Dele, is assembling a handbook for student volunteers in Superhuman Docs. He expects to start a fresh document, add several pages, revise some and discard others, and he wonders whether Claude can reach both levels, the whole document and the individual page.

The Superhuman Docs plugin in the Claude marketplace lists tools, or named operations, for each level. Three of them are document tools:

- `document_create`
- `document_delete`
- `document_outline`

Four more are page tools:

- `page_create`
- `page_update`
- `page_delete`
- `page_describe`

Create and delete tools appear at both levels. An outline tool appears only among the document tools, while the update and describe tools appear among the page tools. Going by the names, starting Dele's handbook corresponds to `document_create`, adding a page corresponds to `page_create`, and revising or discarding one corresponds to `page_update` or `page_delete`.